"Monochrome Executive" is the color palette of the S&P Global funding-digest skill, which builds a single-slide PowerPoint of recent funding deals. Its hex values are `FFFFFF` for the slide background, `1A1A1A` (near-black) for both the header bar and primary text, and `6B6B6B` (medium gray) for secondary text such as labels and the footer. Borders and dividers take `D0D0D0`, while stat card fills and alternating table rows take `F5F5F5`. Muted blue `2B5797` is kept for Capital IQ deal links and is the only blue on the slide.